**Q: In the Cookbook's expense example, does Claude look up a budget for everyone on the team? I count fewer calls than engineers.**

Your count is right. In the regular tool calling run of the Claude Cookbook's Programmatic Tool Calling tutorial (November 24, 2025), `claude-sonnet-4-6` received Q3 expenses for eight engineers, ENG001 through ENG008. It then called `get_custom_budget` for six of them: ENG001, ENG003, ENG005, ENG006, ENG007 and ENG008. ENG002 and ENG004 got no lookup in that response. The function belongs to the tutorial's mock Python API and checks whether an employee has a custom travel budget exception. An employee without one uses the standard $5,000 quarterly limit. Each call took an input such as `{"user_id": "ENG003"}`.